Mechanics at a bike-share company rely on a small Python tool that turns repair notes into tidy maintenance reports through the Claude API. Twice it has stopped with the same vague message, "key problem," and the developer replaced the key both times, though only one of those outages needed it.

The Anthropic Python SDK raises two different exceptions for credential trouble. `anthropic.AuthenticationError` means the API key itself is invalid. `anthropic.PermissionDeniedError` means the key lacks the permissions that the request needs. A separate `except` clause for each one lets the log say which case occurred:

```python
import anthropic

client = anthropic.Anthropic()
try:
    response = client.messages.create(
        model="claude-opus-5-6",
        max_tokens=1024,
        messages=[{"role": "user", "content": "Write a report: rear brake worn, chain slack."}],
    )
except anthropic.AuthenticationError:
    print("The API key is invalid")
except anthropic.PermissionDeniedError:
    print("The API key lacks the permissions this request needs")
```